Month-end close packages and audit support are the two stated uses for one of the skills in Anthropic's anthropics/financial-services repository. Someone supplies Claude with an account or a group of accounts, the entity and the period, and Claude returns a schedule connecting the opening balance to the closing balance. This work is defined by the roll-forward skill in the month-end-closer plugin, whose description ends with "Use for month-end close packages and audit support."